**Which error code a blocked login refresh carries in `claude -p` and the Agent SDK**

A program using the Agent SDK, or a command run in Claude Code's non-interactive mode with `-p`, can have its login renewal stall behind the refresh lock that Claude Code processes on the same machine share. This case is usually transient and isn't a rejected login. It comes with the structured code `server_error`, whereas a rejected refresh token gives `authentication_failed`. The message text starts with `Failed to refresh OAuth token: another Claude Code process is refreshing it or exited mid-refresh`.